An agent tuned to a particular effort level falls back to the model's default in any Claude Managed Agents (beta) session that supplies its own `model` object and names no level. Nothing from the agent's model settings is merged in, because an `agent_with_overrides` value is a full replacement. Asking for a level that the chosen model doesn't support is answered with a 400 error. The place to state a supported level is `effort`, written next to the model `id` in the override's `model` object.